**Am I right that enabling Zoom's Smart Summary and starting it are two separate steps in the Windows SDK?**

You are. The Smart Summary example for the Zoom Meeting SDK for Windows, in the partner-built Zoom plugin of Anthropic's knowledge-work-plugins repository, handles them in separate callbacks. `onSmartSummaryStateSupportedButDisabled` calls `EnableSmartSummary()`, and `onSmartSummaryStateEnabledButNotStarted` calls `StartSmartSummary()`. Each call is made only when the handler is non-null and `IsForRequest()` is false. Two other callbacks report problems: `onSmartSummaryStateNotSupported()` for a meeting that doesn't support the feature, and `onFailedToStartSmartSummary(bool bTimeout)` for a failed start.

```cpp
void onSmartSummaryStateSupportedButDisabled(
    IMeetingEnableSmartSummaryHandler* handler) override {
    if (handler && !handler->IsForRequest()) {
        handler->EnableSmartSummary();
    }
}

void onSmartSummaryStateEnabledButNotStarted(
    IMeetingStartSmartSummaryHandler* handler) override {
    if (handler && !handler->IsForRequest()) {
        handler->StartSmartSummary();
    }
}
```